A research analyst at an asset manager relies on S&P Global and LSEG and talks with colleagues in Slack. He wonders whether those vendors have prepared anything for customers who also use Claude, or whether his firm must build everything itself.

As of Anthropic's Cowork announcement on February 24, 2026, several outside companies had built plugins for joint customers to explore. A plugin, in Anthropic's description, turns Claude into a specialized agent for a role or department. The companies Anthropic named as examples were Slack by Salesforce, LSEG, S&P Global, Apollo, Common Room, and Tribe AI, so all three of the analyst's vendors had done so. Apollo appeared twice in the announcement, since it was also among the providers of new connectors, and Tribe AI's contribution included the Brand voice plugin.